A community theater's volunteer developer set up a tool in which Claude drafts program notes for the spring production. She gave its credential a short lifetime. Now the run has been extended, and she is hunting through the Claude Console for a way to push the end date back.

The Console has no such option. The lifetime of a Developer API key, the secret that lets code call the Claude API, comes from the **Expires** setting chosen in the **Create key** dialog. That setting can't be changed after the key exists.

To get a longer lifetime, she opens the API keys page, clicks **Create key**, and picks an **Expires** value that covers the extended run. She copies the new key when the Console shows it, which happens only once, and sets it in `ANTHROPIC_API_KEY`.